**Q: `ToolUseBlock`, `ToolResultBlockParam`, `TextBlock`: where do these live in the Claude C# SDK? No betas involved.**

All three are in `Anthropic.Models.Messages`, the namespace for non-beta request and response types in the Anthropic C# SDK:

```csharp
using Anthropic.Models.Messages;
```

The same import gives you `MessageCreateParams` and `Model` for the request, `UserMessageParam` and `AssistantMessageParam` for conversation turns, `ContentBlock`, `Speed`, and the tool definition classes whose names start with `Tool`. These are the types that `client.Messages.*` calls use. `MessageCreateParams` and `Speed` are also defined in `Anthropic.Models.Beta.Messages` for beta endpoints, so for non-beta work take the versions from `Anthropic.Models.Messages`.